**Q: Halfway through a conversation I need to give Claude new instructions and swap a tool. Do I have to lose the cached prefix?**

Usually not. On the Claude API, most edits to `system` or `tools` have an append-only form that leaves the cached prefix intact:

- **New instructions:** add a mid-conversation system message, a `role: "system"` message inside `messages`, instead of editing `system`.
- **Tool changes:** use `tool_addition` and `tool_removal` blocks instead of editing `tools`.
- **Temporary text:** use a turn-scoped reminder (`clear_at`) for text that should not persist.

In your case, that means a system message for the instructions and a removal plus an addition for the tool swap. Availability varies by model, so confirm that your model supports each form.